**First week with Managed Agents here. When the coordinator spins up a helper, does my client get told, and what's in the notification?**

Your client is told through a `session.thread_created` event on the session stream. In a Claude Managed Agents multiagent session (beta), each agent works in a thread, its own context-isolated event stream, and this event announces that a new thread exists. Look at three fields:

- `session_thread_id` identifies the new thread.
- `agent_name` names the agent running in it.
- `workflow_run_id` holds the run's id when the thread belongs to a dynamic workflow run (a run suited to work with many pieces, such as hundreds of documents). For any other thread it is `null`.

A helper that the coordinator delegated to outside a workflow run therefore arrives with `workflow_run_id: null`.